On a research team, Jonas commits analysis code locally for days before sharing it. He has been pushing unfinished commits and merging them early just so that parallel Claude Code sessions can see his latest work.

One setting ends that habit. By default, Claude Code starts each new worktree, a separate checkout with its own branch, from the repository's default branch on the remote. Adding this to his Claude Code settings makes new worktrees branch from his local `HEAD`:

```json
{
  "worktree": {
    "baseRef": "head"
  }
}
```

From then on, a worktree created with `claude --worktree` carries the commits he hasn't pushed. Subagent worktrees use the same base, so subagents that run in their own worktrees also start from his local `HEAD`. The only other accepted value is `"fresh"`, the default, which returns to a clean start that matches the remote.